**We're thinking of Auto as a cost-cutting move. Will the model router lower our Claude bill?**

Don't count on savings. Auto, the model router in unified Claude that is in beta for Enterprise plan organizations, is roughly cost neutral overall, and the result differs from one organization to the next.

In Anthropic's testing, total spend across organizations ended up about even. One group stood out: organizations that defaulted to less intelligent models, or tended to select them, tended to pay slightly more. If that describes your members' habits today, a small increase is possible. Your cost can go either way, depending on whether Auto picks larger or smaller models than you'd normally use.